**Filling in a config file for Claude Opus 4.8. Need the model string, the output cap, and the context size.**

The model ID is `claude-opus-4-8`. At its launch on May 28, 2026, Claude Opus 4.8 supported 128k max output tokens and a 1M token context window.

```json
{"model": "claude-opus-4-8"}
```

The 1M token window was the default behavior, not an opt-in, on four platforms: the Claude API, Amazon Bedrock, Google Cloud, and Microsoft Foundry. Keep the two figures in separate config entries, since 1M describes the context window and 128k describes the maximum output.